Is the undocumented thing a parameter or a whole endpoint? The answer picks the mechanism in the Anthropic Ruby SDK. A parameter goes under `request_options:` as `extra_query`, `extra_body` or `extra_headers`, using trusted input only, since a matching name overrides the documented parameter. An endpoint is called, with authentication and retries retained, through `anthropic.request`, which accepts `method:`, `path:`, `query:`, `headers:` and `body:`.

```ruby
anthropic = Anthropic::Client.new
anthropic.messages.create(
  max_tokens: 1024,
  messages: [{role: "user", content: "Hello, Claude"}],
  model: :"claude-opus-5-6",
  request_options: {extra_query: {my_query_parameter: "example"}}
)
```